**`claude plugin marketplace list --json` fields**

`claude plugin marketplace list --json` makes Claude Code print an array with one object per plugin marketplace. Each of these fields is a string:

- `name`: the marketplace's name
- `source`: `github`, `git`, `url`, `directory`, `file`, or `claudeai`
- `repo`: `owner/repo`, for `github` only
- `url`: the clone or fetch URL, for `git` and `url` only
- `path`: the local path, for `directory` and `file` only
- `ref`: the pinned branch, tag, or commit SHA, for `github` and `git` only when pinned
- `installLocation`: where Claude Code cached the marketplace